A 404 status becomes "Error: Resource not found. Please check the ID is correct." A 403 becomes "Error: Permission denied. You don't have access to this resource." A 429 becomes "Error: Rate limit exceeded. Please wait before making more requests." All remaining HTTP error statuses fall through to one template:

```python
return f"Error: API request failed with status {e.response.status_code}"
```

This mapping applies when the exception `e` is an `httpx.HTTPStatusError`. It comes from the helper `_handle_api_error` in the Python MCP Server Implementation Guide, which belongs to the mcp-builder skill in anthropics/skills.